Taking over from a departed colleague, a support engineer at a fintech startup finds that one user's Claude Office add-in behaves differently from everyone else's. She suspects that something was set on that account, but there are no notes, and she doesn't know which setting names to look up.

Per-user settings for the add-in are stored as extension attributes on the Entra user. The usual check names one attribute through `$select`, which requires knowing the key. The `update-user-attrs` command of the `claude-for-msft-365-install` plugin offers a way around that: a GET to Microsoft Graph's `/beta/` endpoint, piped through `jq` to keep only the keys that start with "extension".

```bash
az rest --method GET --uri "https://graph.microsoft.com/beta/users/<upn>" | jq 'to_entries | map(select(.key | startswith("extension"))) | from_entries'
```

With the user's UPN in place of `<upn>`, the output lists every extension attribute on that user.